**How do PHI and a model with mandatory 30-day retention, like Claude Opus 5.6, fit together on the Claude API?**

Start by reading your Business Associate Agreement (BAA). If it covers protected health information (PHI) only when you use zero data retention (ZDR), don't send PHI through a workspace that has 30-day retention. Turning on **Standard data retention** in a workspace meets the retention requirement for Covered Models such as Claude Opus 5.6, but under that kind of BAA the workspace is off limits for PHI.

To use PHI with a model that requires 30-day retention, contact [Anthropic support](https://support.claude.com) or your account team about a separate HIPAA-ready organization. Wait until they confirm that it's ready before you send any PHI.